**Decision guide: audio trouble or an upgrade regression in a Zoom Meeting SDK iOS app**

"iOS Common Issues" is the Meeting SDK troubleshooting guide for iOS that ships with the Zoom plugin in Anthropic's `knowledge-work-plugins` GitHub repository. Its path is `partner-built/zoom-plugin/skills/meeting-sdk/ios/troubleshooting/common-issues.md`. It covers four problem areas, and the symptom determines which one applies:

1. Join/start fails with a generic error.
2. Delegate callbacks are missing or late.
3. Audio route or interruption issues occur.
4. An upgrade brings regressions.

The two questions below lead to the guide's advice for the third and fourth areas.

**Does the fault involve the audio route, an interruption or a return from the background?** The guide gives two instructions for this area. The app should handle route changes explicitly, where a route is the path audio takes into or out of the device. It should also re-sync meeting media state after an interruption, and do the same when it comes back from the background.

**Did the fault appear after an SDK upgrade?** Something that worked before the upgrade and now fails is a regression. The guide says to compare protocol and category signatures against the prior version. It also sets a testing priority: custom UI extensions should be re-tested first, because in the guide's words they are "usually most drift-prone." The word "usually" describes a tendency, so the advice is about where to look first.

When neither question fits, the symptom may belong to one of the first two areas, the generic join/start error or the missing callbacks, each of which has its own checks in the same guide.